A developer comparing two prompts for a Claude API application may see the wordier variant win under a model-based grader. Judges of this kind reliably favour longer answers unless they are told otherwise, so the win may come from length. The judge prompt should therefore say that length earns no credit for its own sake. The effect being corrected here is called verbosity bias.